**Q: How does a command in a Claude Code plugin make use of one of the plugin's skills?**

It mentions the skill by name in the prompt. The plugin-features reference of the plugin-dev command-development skill, in Anthropic's anthropics/claude-plugins-official repository, says that skills provide specialized domain knowledge and that naming one hints that Claude should invoke it. The reference's word is "hint". The skill must be defined in the plugin's `skills/` directory. In the reference's example, a command documents the API file given as `$1` and names the `api-docs-standards` skill:

```markdown
---
description: API documentation with best practices
argument-hint: [api-file]
---

Document the API in @$1 following our API documentation standards.

Use the api-docs-standards skill to ensure documentation includes:
- Endpoint descriptions
- Parameter specifications
- Response formats
- Error codes
- Usage examples

Note: This leverages the plugin's api-docs-standards skill for consistency.
```